An event ticketing company finds a credential for its Claude connection in a public repository. The page for that connection carries the banner "This is a beta tunnel", and the team wants access shut off at once.

For this kind of research preview MCP tunnel in claude.ai, any leak calls for four steps:

1. On the **Tunnels** page, an Owner revokes every active Tunnels API key using **Manage keys** under **Tunnels API**.
2. In **Organization settings > Connectors**, an Owner removes each custom connector that points at the tunnel domain.
3. The Owner archives the tunnel.
4. The company contacts its Anthropic account team.

Archiving is permanent, so this tunnel cannot be brought back afterward. Further steps apply if a private key, cluster, host or Owner's account could also be exposed.